Palo Alto Networks ran a pilot program with Claude in which junior developers worked on a complex product that they had no prior knowledge of. With Claude's assistance, they completed integration tasks 70% faster, according to the company's Claude Platform case study. That case study names Claude 3.5 Haiku and Claude 3.5 Sonnet as the company's models but does not say which one the pilot used.